**Q: Which Claude Desktop version do I need for the "keep this moved folder connected" prompt?**

It depends on who hosts the session. For cloud sessions that Anthropic hosts, the prompt that offers to keep a renamed or moved folder connected is available in Claude Desktop 6.6395.0 or later. If your organization hosts sessions on its own servers, 6.6395.0 isn't enough and a newer version is required.

The operating system matters too: the prompt works only on a Mac with macOS 14 or later. Updating also doesn't help a folder that you last connected with a version that lacked the prompt. Connect such a folder again from its new location.